Prompt caching on Claude Opus 5 (`claude-opus-5`) has three prices, each quoted per million tokens (MTok). A 5-minute cache write costs $6.25 / MTok, a 1-hour cache write costs $10 / MTok, and a cache read costs $0.50 / MTok. A prompt must be at least 512 tokens long to be cacheable on this model.